`url_sources.client_tool_results` on the `web_fetch_20250910` tool in the Claude Messages API sets which client tools' results contribute URLs that web fetch may retrieve. It accepts `{"type": "all"}`, `{"type": "none"}`, or an `only` or `except` list of client tool names taken from `tools[]`. Here, `lookup_docs` stands for a client tool declared in the same request, and it is the only client tool whose results count:

```json
{
  "type": "web_fetch_20250910",
  "name": "web_fetch",
  "url_sources": {
    "client_tool_results": {
      "type": "only",
      "tools": [{"type": "tool_reference", "name": "lookup_docs"}]
    }
  }
}
```